/kb-article is the skill in Anthropic's customer-support plugin that drafts knowledge base articles from resolved issues, common questions and workarounds. Its writing best practices include testing the articles. The skill names two ways to do so: the writer follows the steps personally, or someone unfamiliar with the topic is asked to follow them.